If you open Claude next to a web page and aren't sure what to ask, you still have somewhere to begin. Claude in Chrome, Anthropic's Google Chrome extension for paid Claude plans, proposes prompts and supplies helpful tips that depend on which website you are on at the time. The extension's name for these site-based prompt ideas and tips is contextual suggestions.